The quiz is a post-implementation pattern that Anthropic's Thariq Shihipar describes in his July 6, 2026 field guide to Claude Fable 5. After a long working session, he says, Claude might have accomplished much more than he realized, and reading the code diffs gives him only a light understanding because much of the behavior depends on existing code paths. He asks Claude to supply context and then quiz him on the change. His rule: "I only merge after I pass the quiz perfectly."